Matching human review to the risk of each AI output is the purpose of a four-tier oversight model from Anthropic and Accenture. Its tiers are named automated, sampled, reviewed and advisory, and each comes with example tasks and a cadence for review. The model is part of the guide "Deploying AI from pilot to production," which Anthropic announced in September 2026.